**`mode` on a `fallback_credit_token` object**

`mode` sets how a failing credit token affects a retry in the Claude Messages API. It belongs to the object form of `fallback_credit_token`, which requires `anthropic-beta: fallback-credit-2026-07-01`. With `strict`, the default, a failing redemption is a 400 and the retry is not served. With `best_effort`, the retry is served either way: after a token-layer failure it proceeds at normal price, and `usage.fallback_credit` reports the outcome. A malformed token, and combining `fallback_credit_token` with `fallbacks`, stay hard failures in both modes.

```json
{"fallback_credit_token": {"token": "<token>", "mode": "best_effort"}}
```